"Agents that remember — Memory stores and Dreaming" is Workshop W3 from Code with Claude 2026, a series of workshops run by Anthropic. It is planned for 45 minutes. The materials sit in the `agents-that-remember` folder of the anthropics/cwc-workshops repository on GitHub. A notice at the top of its README marks the contents as sample code that is not maintained and does not accept contributions.